Code written to read a tool's structured `Output` object in a `PostToolUse` hook should not assume the same shape in a `PostToolBatch` hook. In the TypeScript Agent SDK, both inputs use the name `tool_response`, yet the batch version carries serialized `tool_result` content. That batch field lives on each `PostToolBatchToolCall` inside `tool_calls` and is optional, while on `PostToolUseHookInput` it is required.

```typescript
function logResponses(input: HookInput) {
  if (input.hook_event_name === "PostToolUse") {
    console.log(input.tool_response); // structured Output object
  } else if (input.hook_event_name === "PostToolBatch") {
    for (const call of input.tool_calls) {
      console.log(call.tool_response); // serialized tool_result content
    }
  }
}
```